A security reviewer at a law firm is told that an agent will read court papers, and a colleague argues that the risk is low because the papers are public. The `docket-watcher` managed-agent template in Anthropic's anthropics/claude-for-legal repository takes the opposite view. Court filings are public records, but the template treats them as untrusted input. The filer controls the text and can embed prompts, URLs and instructions aimed at the agent. The template's response is three-tier isolation. `docket-reader` is the only tier that touches filings. The `deadline-mapper` / Orchestrator tier sees structured JSON only. `tracker-writer` holds the write tools and never sees raw filings. The reviewer can answer her colleague that the component reading an opposing party's text is kept separate from the component that writes the report and the deadline file.